The authors of Anthropic's "A guide to the anatomy of effective commerce agents" (September 2, 2026) forecast that their architecture will outlast the chat panel. The same agent, they say, can work over voice and can act proactively on a fare drop before the user asks; for a team that already has the evals and tools, those are presentation-layer projects. Further out, they expect some storefront traffic to come from agents shopping on behalf of users, with the same provenance, staging, and approval rules letting a business open its tools to them safely.